Newly arrived as HR lead at a marketing agency, Ingrid is less interested in individual employees on her first day than in the organization itself: its business details, the custom fields it has defined and its subscriptions. The agency uses Justworks, and she works in Claude.

Company-level data is part of what the Justworks Official MCP Server covers. This Claude marketplace listing connects a Justworks account to Claude, and its company and account tools include get_company, get_company_business_info, list_company_custom_fields, list_subscriptions and get_session. By name, get_company_business_info corresponds to the business details Ingrid wants, list_company_custom_fields to the fields and list_subscriptions to the subscriptions. The listing's tagline puts company data first: "Access your company, employee, payroll, and time data". Ingrid reaches these tools by following the "Add to Claude" link and connecting the agency's Justworks account.